Anthropic Sandbox Runtime, known by its command name `srt`, is a lightweight sandboxing tool kept in the GitHub repository anthropics/sandbox-runtime. It enforces filesystem and network restrictions on arbitrary processes at the operating-system level and does not require a container. The enforcement comes from native OS sandboxing primitives combined with proxy-based network filtering. Agents, local Model Context Protocol (MCP) servers, bash commands and arbitrary processes can all be run under it.